`InputRequiredResult` in the Model Context Protocol (MCP) 2026-07-28 schema is the result a server sends when it needs additional input. Only `resultType`, a string, is marked required, and the schema's examples set it to `"input_required"`. The optional fields are `inputRequests` (`InputRequests`), `requestState` (string) and `_meta` (`ResultMetaObject`), though at least one of `inputRequests` or `requestState` MUST appear. Other keys are permitted too.

```ts
interface InputRequiredResult {
  _meta?: ResultMetaObject;
  resultType: string;
  inputRequests?: InputRequests;
  requestState?: string;
  [key: string]: unknown;
}
```